# Worked Example: Formatting and Coloring Credit Metrics

The 3-statement-model skill in Anthropic's anthropics/financial-services repository defines how credit metrics, the leverage, coverage and liquidity ratios of a company, appear in a model. The block opens with a thin border above it and a bold header reading "CREDIT METRICS". Leverage multiples take 1 decimal and an "x" suffix, as in 2.5x, and percentages take 1 decimal and a "%" suffix.

The figures below belong to a hypothetical company and are scored against the skill's thresholds.

| Metric | Example value | Green | Yellow | Red | Result |
|---|---|---|---|---|---|
| Total Debt / EBITDA | 3.1x | < 2.5x | 2.5x-4.0x | > 4.0x | Yellow |
| Net Debt / EBITDA | 1.8x | < 2.0x | 2.0x-3.5x | > 3.5x | Green |
| Debt / Total Cap | 64.0% | < 40% | 40%-60% | > 60% | Red |
| Interest Coverage | 4.6x | > 4.0x | 2.5x-4.0x | < 2.5x | Green |
| Current Ratio | 1.2x | > 1.5x | 1.0x-1.5x | < 1.0x | Yellow |
| Quick Ratio | 0.6x | > 1.0x | 0.75x-1.0x | < 0.75x | Red |

For the three leverage measures, a lower value earns the better color. Total Debt / EBITDA of 3.1x falls inside the 2.5x-4.0x band, and Debt / Total Cap of 64.0% exceeds the 60% limit. Interest Coverage, Current Ratio and Quick Ratio run in the opposite direction, with higher values earning green, so 4.6x coverage passes the 4.0x mark while a 0.6x Quick Ratio sits under 0.75x.

If the same company's Net Debt were negative, the model would show it in parentheses, which indicates a net cash position.